A support engineer named Kwame is building an internal screen with two views: an overview of all the jobs in one environment, and a detail pane that opens when a colleague clicks on a row. Two Work endpoints in the Claude API's beta Environments reference line up with those views. List Work Items lists the work items in an environment, and Get Work Item retrieves detailed information about a specific one.

```
GET /v1/environments/{environment_id}/work
GET /v1/environments/{environment_id}/work/{work_id}
```

Both use `GET`, and the paths differ only in the final segment. Kwame calls the shorter path for the overview, then adds the `work_id` of the chosen item to fill the detail pane.